While reviewing two scripts that start saved Claude Code jobs, Owen notices a mismatch. One sends an extra beta header and the other does not, and he is about to file a bug against whichever one is wrong.

Neither is wrong. Both scripts call the Claude Code routine fire endpoint, `POST https://api.anthropic.com/v1/claude_code/routines/{routine_id}/fire`, which starts a run of a routine saved in Claude Code on the web. The header in question is this one:

```http
anthropic-beta: experimental-cc-routine-2026-04-01
```

The endpoint accepts requests with that header and requests without it, which makes it optional. Owen can leave both scripts alone or make them match. The headers that he must keep are `Authorization` and `anthropic-version`, plus `Content-Type: application/json` when a body is sent. The API is experimental whether or not the beta header is present.